# Design note: introducing an `orders:write` scope to a Claude connector

**Context.** Our MCP server gains a tool that modifies orders. Users already signed in through Claude hold tokens without `orders:write`.

**Decision.** The gate in our HTTP handler will not fail these calls. It will use the MCP specification's Step-Up Authorization Flow and respond:

```http
HTTP/1.1 403 Forbidden
WWW-Authenticate: Bearer error="insufficient_scope", scope="orders:write"
```

On this response Claude asks the user to re-authorize and, if they consent, runs the same tool call again with the new token.

**What the user is asked to grant.** The request is broader than the challenge alone. Claude takes the union of the scopes in our `403` `scope` parameter and our discovery scope. The discovery scope is the `scope` parameter on our initial `401` `WWW-Authenticate` response. Were we to send none there, Claude would use `scopes_supported` from our protected resource metadata, the JSON document that names our MCP endpoint and its authorization server.

**Rollout timing.** The release also edits `scopes_supported`. Claude caches the protected resource metadata and the authorization-server metadata it points to globally by URL, with a default staleness window of about five minutes, so we allow roughly five minutes before expecting the new values. No refresh happens on a timer. The first authorization to re-run discovery successfully after the window picks up the change, which then propagates to all users.

**Failure mode.** Should our discovery endpoint be unreachable during the deploy, Claude serves the stale entry and retries on a later request. The change arrives late, and existing connections are not immediately broken.